# How the skill-creator analyzer works through a benchmark

The analyzer agent of the skill-creator plugin (`agents/analyzer.md`, `anthropics/claude-plugins-official`) has a procedure for examining benchmark results. Three parameters arrive in its prompt:

- `benchmark_data_path` points to the in-progress benchmark.json with all run results.
- `skill_path` points to the skill being benchmarked.
- `output_path` says where to save the notes, as a JSON array of strings.

The procedure has six steps.

1. **Read the benchmark data.** Open benchmark.json, note the configurations tested (`with_skill` and `without_skill`) and understand the `run_summary` aggregates that have already been calculated.
2. **Analyze per-assertion patterns.** Follow each expectation across all runs.
3. **Analyze cross-eval patterns.** Ask whether certain eval types are consistently harder or easier, whether some evals vary widely while others stay stable, and whether any surprising results contradict expectations.
4. **Analyze metrics patterns.** Look at `time_seconds`, `tokens` and `tool_calls`. The questions are whether the skill significantly increases execution time, whether resource usage shows high variance, and whether outlier runs skew the aggregates.
5. **Generate notes.** Write the observations as a list of freeform strings.
6. **Write notes.** Save the list to `{output_path}`.

The sample notes file given for step 6 looks like this:

```json
[
  "Assertion 'Output is a PDF file' passes 100% in both configurations - may not differentiate skill value",
  "Eval 3 shows high variance (50% ± 40%) - run 2 had an unusual failure",
  "Without-skill runs consistently fail on table extraction expectations",
  "Skill adds 13s average execution time but improves pass rate by 50%"
]
```

These figures are illustrations of the format. The second note concerns variance in one eval, and the fourth concerns execution time.